**Forum thread: "My dream ignored the correction I asked for"**

**Question.** My Claude Managed Agents bot tracks inventory for a board-game club. Its memory store says we own 14 copies of a game, and the real number is 12. I ran a dream on `claude-opus-5-6` with `instructions` set to "fix the count in the inventory section to 12". The output store still says 14. Is the field broken?

**Accepted answer.** The field is working as designed. A dream (research preview on the Claude API) is a synthesis pass over a memory store and past session transcripts. It does not act as an editor on the store's text, so imperative commands aimed at specific lines, like "fix the count in section Z" or "change sentence X to Y", generally produce no change.

You have three tools, and each fits a different need.

1. *One exact correction.* Call the Memory Stores API on the output store and edit that memory directly. This is the fix for your count.
2. *High-level steering.* The optional `instructions` field (`Instructions` in C# and Go) is applied throughout the pipeline. It influences what gets read closely, what gets merged or dropped, and how the output store is structured. For your club, try "Focus on game ownership and member preferences; preserve the house-rules entries unchanged; group entries by game title." That names a focus area, protects some content and sets a store-wide convention.
3. *More control over the process.* The Claude Cookbook recipe "Dreaming with a dynamic workflow" shows how to build your own dream with prompts and models you pick. You then decide when it runs, which transcripts it reads and what it does with them.